**Glossary app here: 300 short definitions, many of them fragments. Can each entry be its own citable unit?**

Yes, with a custom content document in the Claude API. This type is meant for lists, transcripts, special formatting and cases that need more granular citations. You supply a list of text blocks, and the API performs no additional chunking, so each block is one chunk, the smallest unit Claude can cite. Plain text and PDF documents, by contrast, get split into sentences automatically.

```json
{
  "type": "document",
  "source": {
    "type": "content",
    "content": [
      {"type": "text", "text": "Latency: delay before a response"},
      {"type": "text", "text": "Throughput: work done per unit of time"}
    ]
  },
  "citations": {"enabled": true}
}
```

Citations then identify blocks by index, counted from 0, so the Latency entry is block 0 and the Throughput entry is block 1.